Before his tutoring app starts its workers, Kenji wants to know how much traffic the one Claude model it uses may receive. His current code fetches every limit and searches the lists of names for a match.

The Claude API can do that search for him. `GET /v1/organizations/rate_limits` has an optional `model` query parameter that narrows the result to the single entry containing that model. It accepts full model names and aliases, so Kenji can pass whichever form his configuration holds, here stored in a shell variable:

```bash
curl "https://api.anthropic.com/v1/organizations/rate_limits?model=$MODEL" \
    -H 'anthropic-version: 2026-10-21' \
    -H "Authorization: Bearer $ANTHROPIC_API_KEY"
```

His code needs to handle one failure case. The endpoint returns 404 if the model is not found, and also if the model has no rate limits for his organization.